The `pause_turn` value of `stop_reason` and an unanswered client `tool_use` block are mutually exclusive in the Claude API. `pause_turn` marks a long-running turn whose server-side loop was paused. Its content may end with a `server_tool_use` block that has not run, but it contains no call that your code must answer. A client tool is one that your own code runs, and a turn that halts so you can run one is labeled `stop_reason: "tool_use"` instead.